A think tank's directory page asks for 100 people from its policy team, receives 93, and shows those as the whole team. Several current researchers are missing from the screen.

The page reads from the Claude Enterprise Admin API endpoint `GET /v1/organizations/rbac_groups/{rbac_group_id}/members`, which needs the `read:rbac_groups` scope. It lists a group's members oldest first, each with `user_id` and `email`, inside a `data` array. Two pagination fields sit beside that array: `has_more` and `next_page`.

Only people who are current members of the enterprise's organizations are returned. As a result, a page can contain fewer entries than the `limit` requested while `has_more` is still `true`. The count of 93 said nothing about whether the list had ended. The directory should decide by `has_more`. A final page has `"has_more": false`, as in a response that ends with `"has_more": false, "next_page": null`.